Elena, who designs conveyor guards, asks Claude for versions of a panel with three to eight ribs. She once received a batch from a script in which every "different" version turned out identical, and she does not want a repeat.

The design-space-explore skill in the Claude for Manufacturing plugin puts a check ahead of everything else. It tells Claude to read the parameters of the model open in Autodesk Fusion and report which ones actually drive geometry. A driving dimension is one whose change makes the geometry regenerate. If a parameter the engineer wants to vary is not a driving dimension, Claude is to stop and say so rather than generate variants that silently ignore it. Should rib count not drive Elena's panel, she is told and no batch is made. The check is detailed in `reference/parametric-check.md`.